**`web_search` and `web_fetch`: on or off by default in self-hosted Claude Managed Agents?**

Off, with one catch. `web_tools.enabled` (`CMA_WEB_TOOLS__ENABLED`) decides whether agents can use those two tools, and its default is `false`. As soon as you set any other `web_tools` setting, such as `web_tools.max_content_tokens` or `web_tools.blocked_domains`, the default flips to `true`.

To give agents web access, set `web_tools.enabled` to `true`. To prepare the other web settings ahead of time while the tools stay unavailable, set it to `false` explicitly instead of relying on the default.